**Can I just let Claude handle pricing, signing things and dealing with my accountant? I'd love to get that off my plate.**

The Claude for Small Business plugin takes on the preparation, and the major decisions remain yours. Claude does the work and shows you what it found, but choices such as what to charge, what to sign and what to send your accountant are for you and your professionals to make. The skills reflect that split: `/close-month` prepares a reconciliation without deciding what changes in your books, and `/plan-payroll` drafts overdue reminders that you read and approve.